A deputy general counsel notices that reviews are being flagged for escalation at the wrong threshold. He wants to correct one number without redoing the whole setup, and he worries that the next upgrade will wipe his change.

Each Claude for Legal plugin keeps a practice profile, the file that its skills read to learn how the team works, at this path:

```
~/.claude/plugins/config/claude-for-legal/<plugin>/CLAUDE.md
```

He can edit it directly for small fixes such as a wrong escalation threshold, a new integration or a policy update, and the profile survives plugin updates. A material shift in the practice calls for more. With a new jurisdiction, a new CLM (contract lifecycle management system) or a new policy, he runs `/<plugin>:cold-start-interview` again for a full re-interview.